**How is Access Transparency categorized in Anthropic's changelog?**

Anthropic's changelog entry on claude.com, titled "Access Transparency is now available," carries two kinds of labels. Under Department it lists Security and Legal, and under Account type it lists API. The feature itself records an `anthropic_access` event in an organization's Compliance API Activity Feed when Anthropic personnel read that organization's retained Claude Messages API or Claude Code content. The API account label fits the stated availability, which is eligible customers on the Claude API and Claude Platform on AWS.